To hold a field in Claude's output to a fixed set of values, list those values with `enum`, or use `const` for a single one. Claude structured outputs return an exact match.

```json
{ "type": "string", "const": "invoice" }
```

The permitted values are simple ones: a string, a number, a boolean, or null. The API answers with a 400 error when an enum contains complex types. On Claude 5.5 and earlier models, some of the schema rules are different.